**Q: We moved our self-hosted Claude Managed Agents server from another provider to `gateway` so we could stop streaming. Now the server won't come up. I assumed leftover settings from the old provider would just be ignored?**

Some of them aren't ignored. The `gateway` provider doesn't accept certain settings, and a self-hosted Claude Managed Agents server won't start if any of those are still present. `inference.model_fallback` is one example, so check whether your configuration still has it.

The order for this move is to remove every setting that `gateway` doesn't accept first and switch providers afterward. To finish turning streaming off, set `inference.gateway.streaming` to `false` and apply the change. The read timeouts of your model gateway and its proxies should already match `limits.model_call_timeout` (20 minutes by default) at that point.